**Five-minute or one-hour prompt cache on Claude Sonnet 5: what's the price gap for, say, a 100k-token style guide?**

The two durations differ in what a cache write costs. Claude Sonnet 5 charges $2.50 per million tokens (MTok) to write to the 5-minute cache and $4 / MTok to write to the 1-hour cache. Both rates are above its $2 / MTok base input price.

For 100k tokens, the arithmetic looks like this:

- Sent as ordinary input: $0.20
- Written to the 5-minute cache: $0.25
- Written to the 1-hour cache: $0.40
- Read back from the cache at $0.20 / MTok: $0.02

The $0.20 / MTok read price is specific to Claude Sonnet 5. Other Claude models have their own cache read rates.